At month end, Priya, an accountant for a clothing boutique, is matching the shop's card takings against its bank deposits. One deposit has a UTR reference number she cannot place, and she wants to check recent sales and payouts too.

The Pine Labs One connector, which links Claude to a merchant's Pine Labs account, lists four tools that bear on this work:

- `getLastTransactions` for recent transactions
- `getSettlementList` for settlements
- `getSettlementByUtr` for a settlement looked up by its UTR
- `getPayoutSummary` for payouts

For the unplaced deposit, `getSettlementByUtr` is the match by name. All results are scoped to the signed-in merchant account, and the connector only shows settlements and payouts; it does not initiate payouts or transfers of funds.